# Memo to service owners: where to start, whichever model you run today

Our services sit on three different starting points: Claude Fable 5.1, Claude Mythos 5.1, and Claude Opus models. All of you can work from the same step-by-step document, the Claude Fable 5.2 and Claude Mythos 5.2 migration guide. It handles those three origins and both destinations. Claude Mythos 5.2 is limited to organizations verified through Anthropic's verification programs, such as the Cyber Verification Program.

Owners on Claude Fable 5.1 also have a short version. First update the model ID, then review five items in this order:

1. **History edits.** Relevant if your own code builds the `messages` array.
2. **Model switches.** Relevant if a router or fallback passes conversations from one model to another.
3. **Computer use toolset.** Relevant if you declare `computer_20251124` on a platform other than Amazon Bedrock. The replacement is `computer_toolset_20260801`.
4. **Advisor.** Relevant if you use the advisor tool and Claude Fable 5.2 becomes its executor, the model that is paired with the advisor.
5. **Evals.** Relevant to everyone.

When you report status, mark each of the first four items either as done or as not applicable, and name the condition that rules it out. A report such as "no router or fallback, so item 2 is not applicable" is enough. The fifth item carries no condition, so it can only be reported as done or pending.

Owners on Claude Mythos 5.1 or a Claude Opus model should follow the migration guide's instructions for their starting model, because the list above describes the move from Claude Fable 5.1.